An intake coordinator spots what looks like a typo in a billing code on a provider's submission. He wants to know whether the mistake sinks the request or can be fixed.

Under rubric.md, the decision policy file of the Prior Authorization Review skill in the anthropics/healthcare repository, an invalid code results in an automatic PENDING status. This applies to ICD-10 diagnosis codes and to CPT/HCPCS procedure codes, and the purpose is to request code clarification or a corrected submission. The Intake & Assessment subskill displays an error giving the code, its type and the reason, then offers three options:

1. Provide a corrected code and retry validation.
2. Continue, with a recommendation of PENDING per the rubric.
3. Abort the review.

If the coordinator has the right code, the first option lets him validate it again. Without it, continuing leaves the recommendation at PENDING.